Security for a deployed tunnel comes partly from the design and partly from the operator. With MCP tunnels on Claude Platform (research preview), the design contributes IP validation, encryption from one end to the other, and connectivity that only goes outbound. The operator contributes configuration and day-to-day operation of the tunnel stack, such as restricting allowed IP ranges, rotating credentials and monitoring logs, and the overall result depends on that work too.